**`builtinToolPolicy` in Code sessions**

`builtinToolPolicy` is a Claude Desktop on 3P (third-party) configuration key for built-in tools. Any tool it sets to `"ask"` requires approval on each call in Code sessions. That part of the key is always applied, meaning the app passes it directly to the Claude Code process. Argument-scoped rules, which match a tool together with its arguments, such as `Bash(curl *)`, take a different route and are applied as managed policy instead.